Proactive is a built-in output style in Claude Code, a set of instructions applied to every response in a session. With it, Claude starts implementing as soon as you send a task. It makes reasonable assumptions about routine decisions rather than stopping to ask, and it doesn't switch to plan mode unless you ask for a plan. It fits when you want Claude to keep working and are ready to correct a wrong assumption. You can redirect Claude at any point.